# Worked example: one knowledge base, two Google Cloud offerings

A team maintains a product knowledge base and wants Claude to answer from it using `search_result` blocks, the content type that attaches a source and a title to retrieved text. The team would like to build on Managed Agents and has two Google Cloud offerings to compare.

**Step 1: check the Google managed offering.** Claude Models on Google Cloud (Google managed) lists search results for the Messages API alone, covering all models. Amazon Bedrock, Amazon Bedrock (bedrock-runtime) and Microsoft Foundry fall in the same group. A build on this offering would be a Messages API build.

**Step 2: check the Anthropic managed offering.** Claude Models on Google Cloud (Anthropic managed) supports search results for all models through Managed Agents and through the Messages API, as do the Claude API and Claude Platform on AWS. The team's preferred design is possible here.

**Step 3: work out how passages reach the agent.** Managed Agents does not accept the blocks in `user.message` events, although the Messages API permits them directly in a user message. The team writes a custom lookup tool and returns passages in a `user.custom_tool_result` event, since tool results are the only accepted route.

**Step 4: set the required field.** Every block the tool returns includes `"citations": { "enabled": true }`, which Managed Agents requires.

**Step 5: test against the product requirement.** The answer page is meant to show a citation beside each claim. With Managed Agents, `agent.message` events contain no citations despite the required setting. The team switches to the Messages API with citations enabled, which is available on both Google Cloud offerings.